**Q: Is there a Voyage AI embedding model I can run on my own hardware? I'd like to tinker locally instead of calling a hosted API.**

Yes, `voyage-4-nano`. It is an open-weight text embedding model under the Apache 2.0 license, which you download from Hugging Face (`voyageai/voyage-4-nano`) and run yourself. Self-hosting is how you use it, since `voyage-4-nano` is not available through the Atlas Embedding and Reranking API.

Its context length is 32,000 tokens. Pay attention to the vector size: `voyage-4-nano` defaults to 2048 dimensions, whereas `voyage-4-large`, `voyage-4`, `voyage-4-lite`, and `voyage-code-4` default to 1024. The nano model also supports 256, 512, and 1024 dimensions, so smaller vectors are an option if 2048 is more than you want to store.